**What kind of connector Claude Tag's Linear connector is**

The Linear connector in Claude Tag is a connection to Linear's HTTP API, which Claude calls to file tickets and post status updates. Two similar-sounding things should not be confused with it. The connector is not an MCP server, and it is not the personal claude.ai connector that an individual member sets up. An admin adds it in Organization settings with an API key from Linear.